**Five mistaken beliefs about `stop_reason` in the Claude Messages API**

`stop_reason` is the response field that explains why Claude stopped generating.

**"A stop reason is a kind of error."** It arrives in the body of a successful response, next to a message, and describes a normal ending. Errors are separate: the request failed to process, the status is 4xx or 5xx, and the response carries error details.

**"My default branch only sees `end_turn`."** A Python `case _:` branch that returns the response text treats anything you didn't list as finished. With structured outputs or strict tools, that includes `schema_enforcement_failed`, which models later than Claude 5.5 can return for output that doesn't match your schema. Add a case for it.

**"If my retry loop returned, the turn is done."** `pause_turn` means the server-side loop that runs server tools hit its iteration limit, and a retry loop resends the paused turn. When the loop has a cap such as `max_requests=5` and spends all five requests, it hands back the last response, whose stop reason can still be `pause_turn`.

**"The last response is the whole answer."** For a turn that paused along the way, it contains only the concluding portion. Displaying the full turn, or continuing the conversation afterward, requires saving the paused responses as well.

**"Every paused turn continues the same way."** Requests that enable Resumable Messages, which are in beta, continue a `pause_turn` response with its resumption token. Leaving the token out of a continuation that enables the feature can produce a 400 error.